**Worked example: revising a report in Google Docs with Claude for Google Workspace**

Priya has a long project report open in Google Docs, along with the sidebar of Claude for Google Workspace, the extension available in beta on Pro, Max, Ultra, Team, and Enterprise plans. In Docs it can draft, rewrite, shorten, and restructure long documents.

**Step 1: point and describe.** She highlights the summary, because selecting text first directs Claude to that part of the file. The extension works best when given an outcome and left to work out the steps, so she writes: "Rewrite the executive summary so it leads with the recommendation and fits in one paragraph."

**Step 2: approve.** The mode selector at the bottom of the sidebar is on its default, "Ask before edits." Claude explains in plain language what it is about to change and waits until she clicks "Allow."

**Step 3: review wording piece by piece.** For a section she wrote carefully, she prompts Claude to propose its text changes as cards. Much like suggestions, each card can be accepted or rejected individually. This is a Google Docs option.

**Step 4: speed up routine work.** She switches to "Accept all edits" and asks, "Make every heading sentence case and fix the numbering in section 4." Ordinary content edits such as these go through without a stop. Anything touching links, external images, web addresses, or someone's access to the file would still wait for her approval.

The same sidebar handles her companion files: it can fix formulas, clean up data, or add a chart in Sheets, and split or restyle slides in Slides.